**Q: I'm new to Claude Cowork. I have a brand guidelines PDF, a Word doc about our voice and a JSON file of tokens. Where do I put them so Claude can make a brand skill, and where does the result end up?**

Drag all three files into one folder on your machine, then give Claude access to that folder in the Claude desktop app. It becomes your working folder. A folder called Brand / System-Source might hold:

```
brand-guidelines-2026.pdf
voice-and-tone.docx
tokens.json
```

The folder serves in both directions. Claude reads your brand files from it, and Claude writes the skill definition back to it. After you ask for a skill such as /on-brand, look for its definition in that same folder.